Knowing when to stop waiting on a Claude API message batch comes down to one comparison: `processingStatus === 'ended'`. Until it holds, a PHP program keeps asking for the batch's current state using the ID it got at submission. The Claude PHP SDK call that answers each time is `$client->messages->batches->retrieve($batch->id)`.

```php
do {
    sleep(10);  // any pause the application chooses
    $current = $client->messages->batches->retrieve($batch->id);
} while ($current->processingStatus !== 'ended');
```

In this loop, `$batch` is what `$client->messages->batches->create()` returned.